**Q: `tag_session()` threw a ValueError even though I passed a string. What can make it fail?**

In the Python Agent SDK (`claude-agent-sdk`), `tag_session()` runs the tag through Unicode sanitization before it stores it. Passing a string is therefore not enough on its own: if nothing is left after sanitizing, you get a `ValueError`. The other cause of `ValueError` is a `session_id` that isn't a valid UUID, so check that value too.

A different exception, `FileNotFoundError`, means the session could not be found. To clear a tag on purpose, pass `None` rather than an empty string.

```python
from claude_agent_sdk import tag_session

try:
    tag_session("550e8400-e29b-41d4-a716-446655440000", "needs-review")
except ValueError:
    print("invalid UUID or empty tag")
except FileNotFoundError:
    print("session not found")
```